Dashboards built by Sofia, an observability engineer at a food delivery company, depend on environment variables deployed to every developer's machine. Her IT team is removing that deployed file, and she wants the data to keep flowing.

Claude Code's OpenTelemetry export, configured by `CLAUDE_CODE_ENABLE_TELEMETRY` and the `OTEL_` variables, moves into the Enterprise Admin Console. Sofia fills in **OTLP endpoint** and the other OTLP fields on the **Telemetry & updates** page.

Her collector requires a token, which adds a condition. If some sessions don't use the organization's connection (the provider or gateway on the **Connection** page), she must set an **OTLP headers helper script** before the variables are removed.

Where managed settings are kept beside the console, the variables stay in them until each computer has Claude Code 2.1.331, or 2.1.336 with `allowedAdminConsoleOrgUUIDs`.